**Reading headers from a beta Messages call in PHP**

Inspecting response headers is possible on beta requests too, and nothing new has to be learned for it. Put the request fields in a single array, add the betas (here the variable `$betas`) under the key `'betas'`, and read headers with `getHeaderLine()`. In the Claude API PHP SDK, the entry point mirrors the non-beta `$client->messages->raw` and is named `$client->beta->messages->raw`.

```php
$response = $client->beta->messages->raw->create([
    'betas' => $betas,
    'model' => 'claude-opus-5-6',
    'maxTokens' => 1024,
    'messages' => [['role' => 'user', 'content' => 'Hello']],
]);

echo $response->getHeaderLine('anthropic-ratelimit-requests-remaining'), "\n";
```